**Invoiced billing decides whether a review happens**

Invoiced billing is the condition that lets a Linked billing app skip Anthropic's review in the Claude Platform OAuth beta. It describes the app owner's organization and has two parts: Anthropic invoices that organization for its API usage, and the organization doesn't buy prepaid credits. An app owned by such an organization is live as soon as it is published. Other apps follow the standard path, in which the owner publishes the app and Anthropic reviews it.